Researchers who want guidance on applying deep learning to single-cell data can find it in a skill built around scvi-tools, a framework that the skill itself calls the leading one for probabilistic models in single-cell genomics. That skill is named scvi-tools, after the framework. It belongs to Anthropic's Bio-Research plugin and is stored at `bio-research/skills/scvi-tools/SKILL.md` in the anthropics/knowledge-work-plugins repository on GitHub.